A shell script that needs a yes-or-no field from Claude can state its whole request in YAML. It lists `model`, `max_tokens` and `messages`, then an `output_config` whose `format` contains `type: json_schema` and a `schema`:

```bash
ant messages create <<'YAML'
model: claude-opus-5-6
max_tokens: 1024
messages:
  - role: user
    content: John wants to schedule a demo for next Tuesday at 2pm. Was a demo requested?
output_config:
  format:
    type: json_schema
    schema:
      type: object
      properties:
        demo_requested: {type: boolean}
      required: [demo_requested]
      additionalProperties: false
YAML
```

Here a heredoc feeds the YAML to the command. This is the JSON outputs feature of structured outputs, used through `ant messages create` in the `ant` CLI.